**Claude made my report and I'm happy with it. How do I get it out so I can send it to my team?**

You have two routes with Claude's file creation feature. Once you've finished iterating on the file with Claude, click Download, or open the file in Google Drive. The Google Drive icon sits beside the Download button in the file preview. Either route lets you finalize the file and share it.

Documents that Claude generates, such as reports, memos and technical papers, can be downloaded or exported to Google Drive in one click. The usual order is to ask Claude for revisions until the content is right, then download or open the file in Drive for finalizing and sharing.